Detailed material in Tribe AI's Brand Voice plugin for Claude Cowork, such as platform-specific query patterns and the tone matrix, is kept in each skill's `references/` folder. The `SKILL.md` file stays focused, and the frontmatter stays lean. Tribe AI lists this layered arrangement of the skill files as a key design decision and names it progressive disclosure.